**What files should I expect inside one of the managed-agent cookbook folders in claude-for-legal?**

Anthropic's `claude-for-legal` GitHub repository keeps each cookbook in its own directory, `managed-agent-cookbooks/<name>/`, and every such directory has the same four parts:

```
managed-agent-cookbooks/<name>/
  agent.yaml               # the orchestrator
  subagents/*.yaml         # the leaves
  steering-examples.json
  README.md
```

The `agent.yaml` file defines the orchestrator, while the YAML files under `subagents/` define the subagents, which the repository's CLAUDE.md calls the leaves. Next to those sit `steering-examples.json` and the cookbook's own `README.md`. The repository has five of these managed-agent cookbooks.